**Q: Enterprise admin here. Where do I manage Claude design systems, and can I stop just anyone from deleting one or changing our default?**

Design systems, the saved brand colors, typography, components, and layout patterns that Claude applies to new designs and decks, are managed in Settings > Design systems. On Enterprise plans, admins can reserve three actions for specific users: publishing a design system, setting the organization default, and deleting design systems. That covers both of your concerns. Keep in mind that the feature is in beta, and on Enterprise it's off until an owner turns on Design systems in Organization settings > Artifacts.